Prosper Global's monitoring, evaluation, and learning (MEL) team measures the effectiveness and outcomes of the humanitarian organization's programs. A core challenge has been establishing consistent analytical frameworks across more than 200 programs. Nayid Orozco said the team's work with Claude includes building and refining logic models for program and strategy design, developing indicator frameworks that set the metrics for measuring outcomes, processing datasets and running statistical analysis in real time, and turning messy source material into program evidence summaries ready for donor reporting, often across English, Spanish, and French.